**Annotated script: fetch, render and install the MCP tunnel chart**

The script below deploys the tunnel stack for MCP tunnels on Claude Platform, a research preview feature, to Kubernetes. All three Helm commands point at one OCI location and pin one version, and they are the same with or without programmatic access (the mode where a setup component authenticates through Workload Identity Federation).

```bash
CHART=oci://us-docker.pkg.dev/anthropic-public-registry/charts/mcp-tunnel

# 1. Defaults
helm show values $CHART --version 2.1.0 > values.yaml

# 2. After editing values.yaml, render for review
helm template mcp-tunnel $CHART --version 2.1.0 \
  -n mcp-tunnel -f values.yaml > rendered.yaml

# 3. Install
helm install mcp-tunnel $CHART --version 2.1.0 \
  --namespace mcp-tunnel --create-namespace -f values.yaml
```

Between steps 1 and 2, each upstream MCP server gets an entry under `gateway.config.routes`:

```yaml
gateway:
  config:
    routes:
      search: http://search-mcp.internal:8080
```

For Anthropic's sample server, the entry is `echo: http://hello-mcp:9000`. When a route names an in-cluster Service, check the cluster's Service CIDR. Some managed Kubernetes distributions allocate it outside the standard private ranges, and in that case `gateway.config.upstream.allowed_ips` belongs in the same file.

Step 2 produces `rendered.yaml`, which your team inspects under its own vetting practices before step 3.

Step 3 depends on the mode. With programmatic access, the setup component executes as a pre-install hook Job, so the command holds until that Job is done, and Helm clears the Job away after a success. Should the command exit with a hook error, that Job is what failed, and the troubleshooting topic to open is setup component authentication failures.